**Q: We push refused requests into a queue and retry them later on another Claude model. How long does the credit token stay good?**

You have 5 minutes. The token from fallback credit, the Claude Platform beta enabled with `fallback-credit-2026-07-01`, expires after that, so your queue needs to send the retry inside the window. While the token is valid, the tokens that the refused request read from its cache are billed at the fallback model's cache read price. Once it has expired, the retry pays the cache write price. A retry that gets served at the normal price is never credited later, so a late retry can't recover the discount.